Real-time analysis of TypeScript and JavaScript code in Claude Code can come from a language server that runs in the background. After installation, working with files in either language is enough to switch it on, because activation is automatic. This is how the TypeScript LSP plugin behaves, as described on its page in the claude.com plugin marketplace.